**Q: I never picked a document format during setup of the Small Business plugin. Will it hold my proposal until I answer?**

No, the deliverable is not blocked. If the preference is unset when a governed skill runs, the document format file in Anthropic's Small Business plugin tells Claude to ask once, briefly: "Quick one — want this as a page here, a Word doc, a Notion or Canva page, or does it depend?"

The answer is stored as the `Output preference` line in the `## Business context` block so that the question is never asked again. If the owner is mid-task and would rather answer later, that run defaults to an HTML artifact, the plugin's styled page.